A subtitle-translation service written in Java shows customers a "trying again…" banner when an agent hits a temporary problem. The banner is driven by a filter on session status, and it hasn't appeared once since the service moved to a self-hosted Claude Managed Agents server.

The filter looks for `rescheduling`, a status that never appears on a self-hosted server, so filtering on it returns nothing. Sessions stay `running` during retries.

Retries show up in events instead. The service should watch for `session.error` events whose retry status has the type `retrying`. The field is `retry_status`, with these spellings in some SDK languages:

| SDK language | Field |
| --- | --- |
| Java, PHP | `retryStatus` |
| C#, Go | `RetryStatus` |

The Java code shows the banner when a `session.error` event's `retryStatus` has the type `retrying`.